Marisol maintains a small logistics app and keeps losing track of which model her sessions move between. Her notes say "switched to opus", but she wants the exact model IDs on both sides of the change.

A `PreModelSwitch` hook in Claude Code (v2.1.251 or later) runs before a requested model switch and receives those details as JSON, on top of the common hook input fields. `from_model` is the ID being left. `to_model` is the ID being adopted, and the hook's matcher is tested against that model's canonical name. `requested_model` records what the request named: an alias like `opus`, a full model ID, or `null` if the default model was requested.

Typing `/model opus` in a Sonnet 5 session produces these values:

```json
{
  "from_model": "claude-sonnet-5",
  "to_model": "claude-opus-5",
  "requested_model": "opus"
}
```

For exact IDs, Marisol should log `from_model` and `to_model`.